**Decision guide: acting on a Zoom Windows Meeting SDK authentication result**

The Zoom Windows Meeting SDK reports authentication outcomes as `AUTHRET_*` codes. The actions below come from the troubleshooting checklist for SDK v6.7.2.26830 in the partner-built Zoom plugin of `anthropics/knowledge-work-plugins`.

**Is there an error at all?** `AUTHRET_SUCCESS` (0) is success and `AUTHRET_NONE` (7) is only the initial status. Neither has a fix.

**Does the code concern credentials?** With `AUTHRET_KEYORSECRETEMPTY` (1), the SDK key or secret is empty, so make sure the JWT token string has content. With `AUTHRET_KEYORSECRETWRONG` (2), the key or secret is incorrect, so check that the app credentials match. With `AUTHRET_JWTTOKENWRONG` (11), regenerate the token using the correct app credentials.

**Does it concern the account?** `AUTHRET_ACCOUNTNOTSUPPORT` (3) says the account does not support the SDK; verify that it has SDK access. `AUTHRET_ACCOUNTNOTENABLESDK` (4) calls for enabling the SDK on the account. `AUTHRET_CLIENT_INCOMPATIBLE` (10) means the account does not support this SDK version, and the remedy is an SDK update.

**Does it concern the service or network?** Retry later after `AUTHRET_SERVICE_BUSY` (6). Inspect the firewall or proxy after `AUTHRET_NETWORKISSUE` (9).

**Is it a timeout?** The checklist gives two readings of `AUTHRET_OVERTIME` (8). Its error table describes a timeout and advises checking the network and retrying, while its quick reference blames an expired JWT token and advises generating a fresh one.

**Is it unknown?** For `AUTHRET_UNKNOWN` (5), read the logs. Logging is switched on through `InitParam`, along with crash dumps:

```cpp
initParam.enableLogByDefault = true;
initParam.enableGenerateDump = true;
```

Log files are stored under `C:\Users\[username]\AppData\Roaming\Zoom\logs\`, also written `%APPDATA%\Zoom\logs\`.